# Where prompts and responses go under Enterprise Frontier Safeguards

Following a request's data is the clearest way to understand Enterprise Frontier Safeguards (EFS). Anthropic launched EFS in beta on November 23, 2026, as Zero Data Retention (ZDR) for eligible organizations that use Claude's most capable models.

**Retention.** Under EFS, Anthropic doesn't retain prompts and responses. Encrypted copies, named Sealed Safety Data, are sent to a bucket in the organization's own cloud account. The location of that data determines a workspace's status. When a workspace uses Anthropic-managed storage, Anthropic stores its Sealed Safety Data, and so the workspace isn't on EFS.

**Platforms.** The beta opened on Claude Platform, Claude Platform on AWS, and Claude Models on Google Cloud (Anthropic managed). Access starts with the Setup guide.

**Choosing buckets and keys on Google Cloud.** The data controls API was added in beta on November 24, 2026, one day after EFS. It sets the Cloud Storage buckets and Cloud KMS keys that EFS uses for a project on Google Cloud's Agent Platform. Setting either a key or a bucket needs Anthropic's approval, so a rollout plan should include that step.

**Bucket health.** Anthropic runs a daily check on a bucket used as customer-owned storage. Two event types added to organization webhooks (a beta feature) on November 23, 2026 report the outcome:

| Event | Sent when |
|---|---|
| `external_storage.failed` | the bucket fails the daily check |
| `external_storage.recovered` | the bucket passes again |

An operations team can open an alert on the first event and close it on the second.